**Q: With `anthropic_beta_skills`, I can count on `latest_version_id` being filled in for every skill, correct? And what exactly does it point at?**

Correct. In this data source from the Anthropic Terraform provider, `latest_version_id` is always set, because a Skill holds at least one version. The attribute is a read-only string on each entry of the `items` list, and it holds the ID of the newest Skill Version. That newest version is what `latest` references resolve to, so reading the attribute tells you which specific version `latest` means for a given skill.

```hcl
data "anthropic_beta_skills" "all" {}

output "latest_versions" {
  value = { for s in data.anthropic_beta_skills.all.items : s.id => s.latest_version_id }
}
```